**Q: We added a second Claude client with just one backup model and handed it the state object from our main client, which has three. Now the SDK complains about an index. Related?**

Yes, the sharing is the cause. With client-side fallback (beta), a middleware retries refused requests on a list of models, and a state object records which model answered. The SDK reports that the state's index is out of bounds when a state has been shared with a middleware whose fallback list is longer. Your main client's list of three is the longer one here.

Create a separate state for the second client and stop passing the main client's state to it. The rule is a separate state for each client, reused across the requests of a conversation.